**zoom-meeting-sdk-windows: how its documents are organized**

The zoom-meeting-sdk-windows skill belongs to the partner-built Zoom plugin in Anthropic's knowledge-work-plugins GitHub repository and covers the native C++ Zoom Meeting SDK for Windows. Its index sorts the documents into four types. Concepts explain why and how, Examples hold complete working code, Troubleshooting is for problem solving, and References are lookup information. The skill says these documents were created from actual debugging of a non-functional Zoom SDK sample.